**I want a hillclimb on my Claude agent to work on tool descriptions and `effort`, and to keep its hands off the agent loop code. Can it be scoped that narrowly?**

Yes. Before any rounds run, `/claude-api hillclimb` asks what to iterate on, and your answer defines what gets edited each round. The options include the system prompt, a specific skill or instruction file, tool descriptions, the model choice or API parameters (`effort`, `thinking`, `max_tokens`), the agent loop or harness code, or whatever moves the target metric.

You are also asked what is off-limits. Name the agent loop code there. The off-limits list is a hard constraint: those parts stay untouched even when changing them looks like it would help the score.